A product manager has two kinds of material for Claude. The launch background should inform every chat about the launch, while a slide-formatting procedure matters only when someone makes a deck. She asks what enters the picture when.

Loading is one row of the comparison table in Anthropic's "Skills explained" guide, published March 5, 2026. Content in a Project, a workspace with its own knowledge base, is always loaded within that project, which suits the launch background. Skills, folders of instructions and resources, load dynamically as needed, which suits the formatting procedure. The table covers three more building blocks. Prompts, the instructions typed in conversation, load each turn. Subagents, specialized assistants with separate context windows, load when invoked. MCP, the Model Context Protocol connection to external tools and data, is always available.